**Take-home exercise of "Agents that remember"**

The "Agents that remember" workshop (Code with Claude 2026, in anthropics/cwc-workshops) closes with a take-home exercise applied to the attendee's own domain. It has three steps: create a memory store, attach it to your Claude Managed Agent, and run Dreaming over your last week of sessions. Two documentation pages are listed: memory stores at https://platform.claude.com/docs/en/managed-agents/memory and Dreaming at https://platform.claude.com/docs/en/managed-agents/dreaming.